**`setRawDataResolution` in the Zoom Windows Meeting SDK**

`setRawDataResolution` is the method, called on the video renderer helper `videoHelper`, that selects the resolution of raw video in the Zoom Windows Meeting SDK. The Zoom plugin's raw video capture guide shows two values. `ZoomSDKResolution_360P` consumes less CPU and bandwidth and is described as good for analysis. `ZoomSDKResolution_1080P` produces better quality and is described as good for recording.

```cpp
// Lower resolution = less CPU/bandwidth
videoHelper->setRawDataResolution(ZoomSDKResolution_360P);  // Good for analysis

// Higher resolution = better quality
videoHelper->setRawDataResolution(ZoomSDKResolution_1080P); // Good for recording
```